**I planned to spread a big Compliance API backfill of local sessions across a week of nightly batches, reusing the cursor. Surely it would error out if that were unsafe?**

It would not error, and that is the risk. For the Claude Enterprise list of sessions on users' machines (`GET /v1/compliance/apps/sessions/local`), complete a list walk, meaning one pass from the first page to the last, within 24 hours of starting it.

An older cursor (the `next_page` value you pass back as `page`) is still accepted. However, it is re-evaluated against the current retention boundary, so sessions whose oldest retained activity is about to age out of the retention period can be skipped. The `created_at` filters let you bound each walk in time so that it finishes within 24 hours.